**Q: I'm new to this. Before my Linux bot even tries to enter a Zoom meeting, what does it need to fetch?**

A: Two things, both through the Zoom REST API. In the pre-join stage described by the Meeting SDK Bot (Linux) guide in the Zoom plugin (partner-built for Claude, in anthropics/knowledge-work-plugins), the bot first gets the meeting schedule: the meeting number, password and start time. It also gets a user's OBF token, which lets the bot join "on behalf of" that user. OBF is not the only token mentioned, since the guide's automatic join-and-recording flow allows either an OBF or a ZAK token:

```text
zoom-rest-api
  -> get meeting metadata
  -> get OBF or ZAK token
```